**Graph tokens still on disk after moving to central management**

An identity engineer's organization recently began managing its Claude add-in from the Enterprise Admin Console. Inspecting a test laptop, she still finds Microsoft tokens in the add-in's local storage and suspects a misconfiguration.

This can be expected behavior in Claude for Outlook. While a member is signed in with an organization that manages the add-in from the Enterprise Admin Console, Microsoft's sign-in library holds new tokens for the add-in's Microsoft Graph calls in memory only. Two kinds of token can nevertheless be in local storage.

First, the library doesn't remove tokens that it saved there earlier, so older ones remain. Second, it continues to save the tokens from an Amazon Bedrock sign-in in local storage, and these include a Microsoft Graph access token with the `User.Read` permission. Signing out of the add-in doesn't delete the tokens that the library keeps.